Marcus tests two versions of his MCP server in side-by-side terminals, and he wants each window to keep its own set of connections.

Private mode in the MCP Inspector's mcpdo tool (v2) does this. He runs one line in each shell:

```bash
eval "$(mcpdo private)"
```

It creates a fresh `0700` directory under `$TMPDIR/mcp-conn-<uid>/` and exports `MCP_INSPECTOR_DAEMON_DIR` and `MCP_INSPECTOR_DAEMON_TOKEN` into that shell. The shell gets its own background daemon and its own connections. Because `$TMPDIR` can be shared, the parent `mcp-conn-<uid>` directory is checked for ownership and symlinks before use.

Private mode separates connections and daemon state between shells, but it is not a security boundary against other processes running as Marcus. Anything with his UID that learns the directory can read its token. A hard boundary needs a separate user account or a container.